A backend developer at a ticketing startup is building a small internal form where administrators paste an identifier and click a button to remove an old key configuration. He needs to know what to collect and how to validate it before calling the Claude API.

The Delete External Key endpoint, `DELETE /v1/organizations/external_keys/{external_key_id}`, has a single path parameter. `external_key_id` is a string that holds the ID of the External Key, and its maximum length is 2048. His form therefore needs one text field, a check that the value is no longer than 2048, and code that places the value at the end of the URL path:

```
/v1/organizations/external_keys/ekey_01AbCdEfGhIjKlMnOpQrStUv
```

The request is still rejected if any workspace references that config.